# Runbook: the periodic sweep for new latency options on Claude Platform

**When to run it.** Someone asks what is left to try, or wants a search beyond the established latency levers for a Claude API application.

**1. Fix the date window.** Find out when the model that the code runs today was released. In the Claude Platform release notes, the entries dated from then on are the relevant ones.

**2. Scan two pages.** Read those release notes entries and the features overview page, the other place where new features, models and settings show up. Both are long, so search them. Record which pages and which span of dates were actually read.

**3. Shortlist by mechanism.** Keep a find if it could mean fewer calls, a shorter time to first token (TTFT), fewer output tokens, faster output, or less time outside the model.

**4. Classify each find by what it changes,** after reading its own documentation page:
- *Request and display setting:* aims to shorten the wait, or the visible part of it, without altering what the model can do.
- *Loop and output change:* alters what the model sees or writes.
- *Tradeoff:* exchanges dollars, capability or answers for seconds.

**5. Note finds that affect only the visible wait.** Compare them with the three known levers of that sort: streaming user-facing requests, filling the thinking phase, and acting on long tool inputs as they stream. These shift the felt length of a wait more than its real length, so report them in those terms.

**6. Run the eval.** A find remains a candidate until it passes the same eval as established levers. The levers aimed at perceived wait get no exemption.